`vendor-management`, `process-optimization` and `change-management` are three skills (domain knowledge that Claude uses automatically when relevant) in Anthropic's Operations plugin from anthropics/knowledge-work-plugins. `vendor-management` covers evaluating, comparing and managing vendor relationships, including contracts, performance and risk. `process-optimization` covers analyzing and improving business processes by identifying bottlenecks, reducing waste and streamlining workflows. `change-management` covers planning and executing organizational or technical changes through communication, training and adoption.